# Change approval checklist: Helm install of a Claude Enterprise MCP tunnel

Use this list when you approve a change that deploys the MCP tunnel stack to Kubernetes with Helm 3.19 or later. Each item can be checked from the change request and its attachments.

1. **The chart reference is complete.** It starts from `oci://us-docker.pkg.dev/anthropic-public-registry/charts/tunnel` and ends in `:<chart-version>@<chart-digest>`, filled with the version and digest that the engineer verified.

2. **The manifests were rendered.** The engineer ran this in the directory that contains `values.yaml`:

   ```bash
   helm template mcp-tunnel \
     oci://us-docker.pkg.dev/anthropic-public-registry/charts/tunnel:<chart-version>@<chart-digest> \
     -n mcp-tunnel \
     -f values.yaml > rendered.yaml
   ```

3. **Images are accounted for.** Each `image` in `rendered.yaml` carries a verified digest. One case differs: an image that the team built on top of a verified one for a forward proxy shows the team's own digest.

4. **A blank digest halts the run.** Given an empty digest, Helm installs whatever chart the registry serves. If a script fills in the digest, confirm that it exits when the value is empty.

5. **The install command matches.** The release name still contains `mcp-tunnel`, and a rollout check follows the install:

   ```bash
   helm install mcp-tunnel \
     oci://us-docker.pkg.dev/anthropic-public-registry/charts/tunnel:<chart-version>@<chart-digest> \
     -n mcp-tunnel \
     -f values.yaml &&
     kubectl -n mcp-tunnel rollout status deployment/mcp-tunnel
   ```

6. **The pin will be kept.** The change includes a step that saves the chart version and digest beside `values.yaml`, since every later change to the install depends on them.